Joe Stych, Zapier's Head of Product Marketing, described his review loop for homepage concepting in Claude Cowork as "lightweight but deliberate." He looks at the output, gives directional edits, and lets Cowork regenerate. The hard part now, he said, is judgment. He gave three examples of it: knowing when a line sounds wrong, catching a bad metric before it ships, and noticing when messaging drifts from what the product actually does.